# Glossary of Terms in Three Common Room Plugin Skills

These entries explain recurring terms in the `prospect`, `watchlist` and `manager-report` skills of the Common Room plugin for Claude.

**Champion move.** A champion leaving for a new company is one of the changes that `watchlist` looks for when it sweeps accounts and champions since the last check. The others include intent spikes, new people engaging and buyers who left.

**Coaching flags.** These appear in the 1:1 prep from `manager-report`. The report also contains a team snapshot with team totals and per-rep activity counts, the plays the team worked, and trends.

**ICP.** The ideal customer profile is a yardstick in two skills. The `prospect` skill qualifies a pasted list against it, and `watchlist` scores each champion's new company against it.

**Lookalike search.** A request such as "find companies like [X]" is handled by `prospect`, which also supports iterative refinement.

**Organization and ProspectorCompany.** The `prospect` skill separates the two. An Organization is an existing account, and a ProspectorCompany is a net-new company.

**Ranking.** The `watchlist` skill ranks what to act on and hands the follow-up to research, outreach or Contact Actions. By contrast, the plugin's README says `manager-report` never scores or ranks reps.

**Scheduled run.** The README says `watchlist` works well when run this way.

**Segment.** A segment is where results can be saved. The fits from a list qualified by `prospect` can be saved to one, and any list in a manager report can become one.